**How do I see what Claude is connected to in my channel, and what it runs on a timer?**

Both are on the channel's Claude Tag Configure page on claude.ai, which the **Configure** link under any Claude reply opens.

For access, look at the **Tools and access** tab. It shows the channel's resolved connections along with any allowed domains. As a member you can read those two lists, but you can't change them from that tab.

For timed work, open the **Scheduled tasks** tab. It lists the channel's routines, the jobs Claude does on a schedule such as a morning digest, and gives each one's schedule, status, and last run.